**Same Claude Managed Agents tasks, two Haiku models, no thinking config sent. Should they think equally often?**

No. When no thinking setting is sent, Claude Managed Agents applies its own settings for each model, and the models may end up thinking at different rates. In Anthropic's October 7, 2026 test of 79 scripted tasks, neither model received a thinking setting or an output limit, and Claude Haiku 5.5's effort was set to `medium`. Claude Haiku 5.5 used thinking in 59% of requests, and Claude Haiku 4.5 used it in 22%. A comparison set up this way reflects each model as served rather than two models at matched settings.